Anthropic makes the final decision, approving or declining, but the first check belongs to the company that serves Claude to the customer. That company uses its own systems to determine whether each customer qualifies, then places an eligible mark on the customer's user profile, the API record that identifies whose requests are whose. This is the flow wherever customers must be eligible for Enterprise Frontier Safeguards (EFS), in beta for customer traffic, unless Anthropic has said that the company's customers apply directly.